**A new session that appears while you work in another**

You can be working in a manual session in Claude Code Desktop, or have none open, and a due task still gets a brand-new session of its own on your computer. The trigger is a schedule check that Desktop performs every minute for as long as the app stays open. This is the way local scheduled tasks are launched.